Users of a home brewing advisor on `claude-opus-5-5` say that it seems to lose its train of thought late in long chats. The developer has no error to go on, only a hunch that the app disturbs Claude's earlier reasoning, and isn't using Claude Code.

The thing to rule out is a failed prefix check: the Claude API treats a thinking block as invalid when content before it changed after Claude produced it. Request bodies can confirm or dismiss the hunch. Capture them for one conversation that includes a compaction (a summary of earlier messages) or a tool change, since plain turns don't reach the code that handles those events.

Then compare each request body with the one before it, leaving out its new turns. A remaining difference in `system`, `tools`, or earlier `messages` is the change to investigate.